**New to this: what is each Python package in the Claude RAG cookbook for?**

The Claude Cookbook guide on Retrieval Augmented Generation (RAG), published July 2, 2024, groups its Python libraries by job:

- `anthropic` is how the notebook interacts with Claude.
- `voyageai` generates high-quality embeddings from Voyage AI, which the basic RAG system uses with an in-memory vector database.
- `pandas`, `numpy`, `matplotlib` and `scikit-learn` handle data manipulation and visualization.

So one library talks to the model, one produces the embeddings, and the other four work with and display the data. You'll also need API keys from both Anthropic and Voyage AI.